Nearly $2m in cost savings and a full resolution time cut by 50% followed from automating over 50% of support tickets, Anthropic reports in its case study of Assembled. The tool used was Assembled Assist, an omnichannel AI agent and copilot for customer support that runs on Claude. The Assembled customer that recorded these results was Thrasio.